While designing database tables for an agent monitoring tool, a data engineer named Oluwaseun assumed that every Claude agent session on Amazon Bedrock was a single line of work. He put one thread ID column in his sessions table and considered the job finished.

That layout is too narrow for Managed Agents, a beta interface of the Claude API. Each Managed Agents session on Amazon Bedrock has one primary thread plus zero or more child threads, where a thread is an execution thread within the session. A session therefore always has its primary thread, and it may have no child threads, one, or several.

Oluwaseun moves threads into their own table, with many rows allowed per session. To fill a row, he calls Get Session Thread (Amazon Bedrock), which retrieves one thread at a time:

```
GET /anthropic/v1/sessions/{session_id}/threads/{thread_id}
```